The document integrity rules of the `k12-lesson-plan-creation` skill in anthropics/k12-teacher-skills require every in-document reference to point at something that exists in the lesson package, the set of documents made for one lesson. "Jot it in the table below" means that the table is on the page. An exit ticket collected separately prints as its own piece, and a reference table uses the same numbers as the problems it supports. A task's prompt, what it works from, its supports and its answer space stay together on one page.